**Q: I assumed Claude's Slack config lives only on each channel. Is there anything above that?**

There are two levels above it. Claude Tag, which is Claude answering mentions in Slack threads, keeps settings in three places. At the top are your organization's Slack defaults, found in claude.ai. Each Slack workspace inherits from those defaults, and each Slack channel inherits from its workspace. Don't expect one uniform rule for how values flow down, because every setting has an inheritance rule of its own. This matters when you script configuration with the Claude Tag API (beta, for Claude Enterprise organizations only): a channel's behavior can depend on values stored higher up.